The search-strategy skill is part of the enterprise-search plugin in Anthropic's GitHub repository anthropics/knowledge-work-plugins, where it lives at `enterprise-search/skills/search-strategy/SKILL.md`. Its job is query decomposition and multi-source search orchestration. According to its description, the skill breaks natural language questions into targeted searches for each source, translates queries into the syntax that each source uses, ranks results by relevance, and handles ambiguity and fallback strategies. The plugin around it searches a company's tools, such as email, chat, documents and wikis, from one place.